**List Project Tag Keys as a go or stop check**

List Project Tag Keys decides whether a tagging run should continue. Code that uses the Claude Admin API's beta project tag endpoints calls it at the start of every run:

```
GET https://api.anthropic.com/v1/organizations/apps/project_tag_keys
```

A `404` error from this request means the run should stop. In the requests that follow, a project ID is to be treated as an opaque string and sent unchanged.